# How to Move a Remote Participant's Camera with the Zoom Meeting SDK

These steps follow the Windows Meeting SDK guide in the partner-built Zoom plugin (anthropics/knowledge-work-plugins). They use `IMeetingCameraHelper`, the interface that controls a remote participant's PTZ camera. PTZ stands for Pan-Tilt-Zoom, and control is possible only once the participant has granted permission.

**1. Get the helper for one user.** Pass the participant's ID to the `IMeetingVideoController`, here called `videoCtrl`. Stop if the result is null, because that user either doesn't exist or has no controllable camera.

```cpp
IMeetingCameraHelper* cameraHelper = videoCtrl->GetMeetingCameraHelper(targetUserId);
if (!cameraHelper) return;
```

**2. Check for control, and request it if missing.** When `CanControlCamera()` returns false, send a request and wait for the callback that confirms permission. Any return value other than `SDKERR_SUCCESS` means the request failed, and one possible cause is that the user has no PTZ camera.

```cpp
if (!cameraHelper->CanControlCamera()) {
    SDKError err = cameraHelper->RequestControlRemoteCamera();
    if (err != SDKERR_SUCCESS) {
        // Request failed - user may not have PTZ camera
    }
    // Wait for callback to confirm permission granted
    return;
}
```

**3. Move the camera.** `TurnLeft` and `TurnRight` pan, `TurnUp` and `TurnDown` tilt, and `ZoomIn` and `ZoomOut` zoom. Each of the six methods takes a range value between 10 and 100, with 50 as the default. Raising the value produces faster or larger movement.

```cpp
cameraHelper->TurnLeft(50);   // Pan left
cameraHelper->TurnUp(50);     // Tilt up
cameraHelper->ZoomIn(50);     // Zoom in
```

**4. Release control.** Call this on the same helper when the app is done with the camera.

```cpp
cameraHelper->GiveUpControlRemoteCamera();
```